# Review comments on an event-signup extractor in TypeScript and PHP

This change adds Claude structured outputs (responses in JSON that follow a supplied schema) to a Node service and a PHP backend. Both halves need a fix.

**Comment 1, TypeScript: wrap the Zod schema.** The draft sets `output_config: { format: SignupSchema }`. The Claude TypeScript SDK expects the Zod object to pass through `zodOutputFormat()` first, because that helper performs the schema transformation. Validation of the reply is the job of `parse()`, which returns a `parsed_output` typed to match the schema.

```typescript
import { z } from "zod";
import { zodOutputFormat } from "@anthropic-ai/sdk/helpers/zod";

const SignupSchema = z.object({
  attendee: z.string(),
  needs_parking: z.boolean()
});

const client = new Anthropic();

const response = await client.messages.parse({
  model: "claude-opus-5-6",
  max_tokens: 1024,
  messages: [{ role: "user", content: "Extract the signup: Lee will attend and is driving." }],
  output_config: { format: zodOutputFormat(SignupSchema) }
});

console.log(response.parsed_output);
```

**Comment 2, PHP: the model class looks right.** It implements the `StructuredOutputModel` contract, pulls in the matching trait, and has PHP 8 typed properties, from which the SDK derives and transforms the JSON schema. Passing the class name to `$client->messages->create()` as `outputConfig: ['format' => Signup::class]` is also correct.

```php
use Anthropic\Lib\Concerns\StructuredOutputModelTrait;
use Anthropic\Lib\Contracts\StructuredOutputModel;

class Signup implements StructuredOutputModel
{
    use StructuredOutputModelTrait;

    public string $attendee;
    public bool $needs_parking;
}
```

**Comment 3, PHP: narrow before reading.** The draft reads `$message->parsedOutput()->attendee` in one step. A `Signup` instance comes back only on success; a failed parse produces `null` or an error array. Please change it to:

```php
$signup = $message->parsedOutput();
if ($signup instanceof Signup) {
    echo $signup->attendee;
}
```